Once a quarter, someone at a furniture e-commerce shop downloads the newest signed statement about Anthropic's access records, checks it, and discards it. Each check passes, yet it says nothing about whether history changed between quarters.

That signed statement is a checkpoint of the Access Transparency transparency log (beta): a short text giving the log's origin, size and root hash. A verifier needs somewhere durable to store the last checkpoint it verified. With nothing saved, the shop only learns that the log is consistent today. With the previous checkpoint kept, a consistency proof can show that the log has been consistent since the shop started watching.

The schedule should change too. Verification should run daily at a minimum, and an hourly job is a reasonable choice.